**A research-and-coding assistant billed to Google Cloud**

Imagine an assistant that looks things up online, runs code and edits files. On the web side it can use search and fetch, both with dynamic filtering, and it can apply web domain restrictions. On the code side it can draw on the bash tool, the text editor tool and the code execution tool. This design needs no beta-labeled feature. Every piece is a Messages API feature offered by Claude Models on Google Cloud (Anthropic managed), in which Google Cloud manages access and billing while Anthropic runs the Claude API.